While editing a draft `SKILL.md`, an author reaches a sentence defining what PDF files are. "Can I assume Claude has this information?" is one test to run on it. Two more follow: "Does Claude really need this explanation?" and "Does this paragraph justify its token cost?" The definition fails, since knowledge of PDFs can be assumed. These three challenges come from the default assumption of Agent Skill authoring, which holds that Claude is already very smart and should receive only the context it lacks.